# Questions before moving a CLI team to the Claude Desktop Code tab

**Should we strip terminal-oriented keys from our Claude Code settings?**
There is no need. In a local Code tab session some keys act differently or show no effect, since the tab replaces the terminal interface, but they continue to apply in the terminal.

**Which interaction settings lose their effect?**
Among others, `awaySummaryEnabled` does nothing there. A question from Claude stays open for a user to answer because `askUserQuestionTimeout` doesn't apply, and approving a plan offers no clear-context option regardless of `showClearContextOnPlanAccept`.

**Can we still show users our own messages?**
Partly. From Claude Desktop v5.1231.0, `companyAnnouncements` displays one announcement, chosen at random from the managed source that applies on the user's computer, when the user first opens the Code tab after starting the app. With several announcements set, a given user may not see a particular one. The text of `pluginTrustMessage` doesn't appear in the warning shown when a plugin is installed.

**Will users be prompted before Bypass permissions mode?**
Yes. The Code tab has its own confirmation, which `skipDangerousModePermissionPrompt` doesn't skip.

**Do our worktree and pull request settings carry over?**
Not in a local session. The worktree that the Code tab creates for a session doesn't use `worktree.baseRef`, `worktree.sparsePaths` or `worktree.symlinkDirectories`. Links to pull requests use the pull request's own URL rather than `prUrlTemplate`.

**Can we standardize the transcript display with `verbose` or `viewMode`?**
No. The choice belongs to each user, under **Transcript view** in the session menu.